# Questions and answers: where Claude Code skips plugin updates in Claude Desktop on 3P

**What is the baseline?**
In Claude Desktop on third-party (3P) 7.37095.0 or later, Claude Code silently updates plugins in local Code sessions when their marketplace has auto-update on. It doesn't update marketplaces listed in `allowedPluginMarketplaces`, so an administrator's pin there holds.

**In which sessions does Claude Code make no updates?**
It makes none in these cases:

- Tasks and Chat conversations
- Every Code session when `inferenceGatewayAuthScheme` is `x-api-key`
- Code sessions on an SSH host or in WSL before Claude Desktop 20.3155.0, or before 19.39161.0 with the Enterprise Admin Console
- Code sessions that the organization's launcher starts, when the launcher passes on the environment variables that it receives

**Are those Code sessions guaranteed to stay without updates?**
No. `FORCE_AUTOUPDATE_PLUGINS`, which a user can set in their own Claude Code settings, switches the updates on in these Code sessions as well.

**Do newer versions always update plugins on SSH hosts and in WSL?**
No. Claude Desktop leaves those updates off under restrictions such as `allowedWorkspaceFolders`, `blockReadsOutsideWorkingDirectories`, `allowedPluginMcpServers`, or `isLocalDevMcpEnabled` set to `false`.

**If Claude Code updates nothing on an SSH host, do the plugins there stay the same?**
Not necessarily. When an SSH session starts, Claude Desktop copies the plugins that are enabled on the device to the host. A plugin that a local Code session updated earlier can get to the host that way.